`CLAUDECODE` is an environment variable that Claude Code sets to `1` in the subprocesses it spawns. These are the Bash and PowerShell tools, tmux sessions, hook commands, status line commands, and stdio MCP server subprocesses. IDE extensions set it in their integrated terminals as well. A script can read it to detect that it is running inside a subprocess spawned by Claude Code. To tell whether a tool call or hook spawned the process directly, rather than it running inside a stdio MCP server Claude Code started, check `CLAUDE_CODE_CHILD_SESSION` instead.